**`display: "summarized"` in a streamed response**

`display: "summarized"` is the thinking setting under which a Claude Messages API stream sends a summary of the model's thinking. The summary text is the `thinking` string of `thinking_delta` deltas:

```json
{
  "type": "content_block_delta",
  "index": 0,
  "delta": {
    "type": "thinking_delta",
    "thinking": "Let me solve this step by step..."
  }
}
```

Claude Opus 5.6 and Claude Sonnet 5.6 differ in timing: summaries don't stream while the model thinks. A `thinking` block's summary, if it gets one, arrives once that block's thinking is over.